**Co-browsing session drops after a page refresh**

Refreshing the page can disconnect a Zoom Cobrowse session, the real-time link through which a support agent views and assists in a customer's browser. This symptom is listed among the common issues in the customer support co-browsing guide of the partner-built Zoom plugin. The stated solution is for the developer to implement an auto-reconnection pattern.